**What's `cacheScope` in an MCP prompt list, and can I skip it?**

You can't skip it on Model Context Protocol (MCP) version 2026-07-28, where `cacheScope` is a required member of `ListPromptsResult`, the result a server returns for `prompts/list`. The field states the intended scope of the cached response and accepts exactly two strings, `"public"` and `"private"`. They mirror the HTTP headers `Cache-Control: public` and `Cache-Control: private`. A public response holds no user-specific data and may be served across authorization contexts, whereas a private one may be reused only within the same authorization context.

```ts
cacheScope: "public" | "private";
```